**Can I stage a plugin build for QA without members getting it?**

*Looking for something like a staging slot for an organization-owned plugin in Claude Enterprise.*

A pin gives you that. Choose the current version with `POST /v1/organizations/plugins/{plugin_id}` in the Plugins API, and the plugin becomes pinned. A later version, whether uploaded through the API or stored by a Git synchronization, advances `latest_version_id` (the newest version) while `served_version_id` (what members get) stays put until someone chooses the new one. Members keep the current version while the build is scanned and tested, and you promote it when ready.

Weigh the cost first: a pin cannot be undone. Also note that a version an administrator saves in claude.ai follows separate rules and might be served unchosen if the pin was last set in claude.ai.